**Q: We've run the Claude Office add-in on extension attrs for a while. I assume a bootstrap endpoint refreshes and authenticates the same way?**

No, it differs on both counts. Extension attrs, the flat per-user strings, refresh through the token cache, so changes lag by about one hour. Their authentication is passive, because they rely on Entra token claims.

A bootstrap endpoint, the HTTPS service you host to return per-user JSON, puts both jobs in your hands. You control refresh through `bootstrap_expires_at` rather than waiting on the token cache. Authentication is active: your endpoint has to validate the JWT itself. The claude-for-msft-365-install plugin's bootstrap guide lists these among the differences between the two approaches.